Organizations that already hold an Anthropic commitment can put it toward a generative media platform offered in the Claude Marketplace. This option depends on the commitment being an existing one. The platform is fal, whose Marketplace listing states that it is available there and presents fal Agent, its Claude-powered creative agent for images, videos, audio and 3D assets.